# Troubleshooting: Claude Code launch problems in the VS Code extension

## The chat panel fails with `unknown option`

**Cause.** The setting `claudeCode.claudeProcessWrapper` names the executable that the Claude Code VS Code extension uses to launch the Claude process. When the extension bundles its own binary, it passes that binary's path as the first argument. A `claude` binary older than Claude Code v2.1.339 takes the path for a prompt, and it can then fail with `unknown option` errors.

**Fix 1: use a newer binary.** Point the setting at a binary from Claude Code v2.1.339 or later.

**Fix 2: keep the older binary (macOS or Linux).** Point the setting at an executable shell script that discards its first argument and forwards the others:

```sh
#!/bin/sh
shift
exec /opt/claude-old/claude "$@"
```

## Sessions behave differently after setting the wrapper

This is expected. Setting `claudeProcessWrapper` affects more than which binary runs. Conversations can begin in a different permission mode, for example, and terminal and tab access is unavailable.

## The extension has no binary for my platform

Install Claude Code separately and set `claudeCode.claudeProcessWrapper` to that `claude` binary. The setting has no default value.

## `CLAUDE_CONFIG_DIR` seems to have no effect

Look at the entry in `claudeCode.environmentVariables`, the list of `name` and `value` objects that sets variables for chat panel sessions (default `[]`). A value like `./config` is relative, so the extension ignores it. A value like `~/claude-config` relies on `~`, which the extension doesn't expand. Write the full absolute path.